Nothing should be created on the customer's side until you've asked your Anthropic account team how to proceed. Picture a customer eager to provision storage right away for the Enterprise Frontier Safeguards (EFS) you offer on Claude Models on Google Cloud (Anthropic managed) or Claude Platform on AWS. Have them pause while you obtain the steps from the team, since on these platforms the team is where the procedure for a customer's own bucket and key comes from.